**Q: I'm new to this. If I hook Papermark up to Claude, what can I actually ask it to do? Do I need to learn commands?**

You write your requests in natural language. According to Papermark's Claude marketplace listing, the Papermark plugin lets you create the structure of a data room (Papermark's secure workspace for deal documents), upload documents, upload new versions of documents and search across files. It can also generate secure share links, and the listing names three protections for those links: expiration dates, NDAs and dynamic watermarks. A founder could, for example, ask Claude to set up a data room structure, upload a revised deck as a new version and then produce a share link with an expiration date.